Before a de novo binder design run can start, Claude has to be told what the target is, what it looks like and how to reach the tools. A UniProt accession with residue range and FASTA defines the target domain. Protein Data Bank files in mmCIF or PDB format supply experimental structures containing it. One page of Markdown, named `TOOLS.md`, gives the location of the GPU work and the way to call every tool. These three items are the inputs that Anthropic's Binder Gauntlet skill requires.